An infringer who receives a cease-and-desist letter can keep selling inventory during negotiations, whereas a marketplace takedown is often done in days. A platform report, however, cannot touch the infringer's DTC site, wholesale, social or physical retail activity. Since the two routes are not mutually exclusive, the advice for marketplace-based conduct is to use both, aim the letter at the off-platform conduct, and state in the pre-send brief if the takedown is filed, queued or declined, with the reason. That reasoning belongs to the `cease-desist` skill in the ip-legal plugin of Anthropic's claude-for-legal repository.